**Are Agent Skills and MCP features inside a Claude ZDR arrangement?**

*I'm wiring up Skills and some MCP servers, maybe through tunnels. Does any of that fall under ZDR or HIPAA readiness?*

None of it does. These three Claude API features are eligible for neither zero data retention (Legacy or Enterprise Frontier Safeguards ZDR) nor HIPAA readiness:

- **Agent Skills** (`/v1/skills`, or `/v1/messages` with `skills`): skill data is retained according to Anthropic's standard policy.
- **MCP connector** (`/v1/messages` with `mcp_servers`): data is likewise retained according to the standard policy.
- **MCP tunnels** (`/v1/tunnels`): this feature is a research preview.

Don't rely on the API to block them. Under ZDR, data that these features handle falls outside your arrangement.